**Why raising effort can make an agent seem quieter**

A team moves its agent to a higher effort level and gives it a longer chain of tool calls. Afterward, users wait minutes without any text, and the wrap-up describes just the most recent step instead of the whole job. Both symptoms fit a default tendency that grows with effort and with chain length: during long tool-calling turns, Claude Fable 5.1 addresses the user less often than Claude Fable 5 does.